**`is_error` on a tool result for invalid streamed input**

`is_error` set to `true` marks a `tool_result` content block in the Claude Messages API as a failure. When fine-grained tool streaming produces input that does not parse, the client returns such a block. Its `content` is the `INVALID_JSON` wrapper, a single-key JSON object holding the raw input, serialized to a string.

```json
{
  "type": "tool_result",
  "tool_use_id": "toolu_01A09q90qw90lq917835lq9",
  "is_error": true,
  "content": "{\"INVALID_JSON\": \"<the unparseable input you received>\"}"
}
```